**Phases of agents, planned by an agent and carried out by the server**

Imagine a Claude Managed Agents (beta) agent facing three hundred support transcripts. With dynamic workflows on, it can author a program that puts many agents to work phase by phase and merges their results. The developer does not write that program, and the server executes it in the background. The program is called a workflow, and the server's execution of it is called a workflow run. Both depend on the `multiagent_20261001` type, unavailable on Amazon Bedrock.